**Env imports?**

*Rust, Claude Managed Agents. Just need the `use` line for making an environment.*

All three types sit in the `environments` module under the crate's beta types:

```rust
use anthropic::types::beta::environments::{
    BetaCloudConfigParams, BetaLimitedNetworkParams, EnvironmentCreateParams,
};
```

`EnvironmentCreateParams` is what you hand to `client.beta().environments().create(...)`. `BetaCloudConfigParams` is the cloud config you set on it with `.config(...)`, and `BetaLimitedNetworkParams` describes limited networking, passed to the cloud config through `.networking(...)`. The path follows a pattern in the `anthropic` crate: types live in the module named for their resource, which is why agent types come from `anthropic::types::beta::agents` instead.